Delegation to subagents and background workflow programs both start out turned on, and under each of them agents may be defined on the spot by the agent or by a workflow. In setting names, `subagents`, `workflows` and the `inline_agents` option beneath each are enabled by default. A Claude Managed Agents (beta) agent gets these defaults from a definition containing just:

```json
{
  "multiagent": { "type": "multiagent_20261001" }
}
```

The same type allows an advisor model alongside the other two approaches, and any of the three can be turned on or off. On Amazon Bedrock, `multiagent_20261001` is unavailable, as are advisor models.